When a virtual machine running a Claude Code session in Anthropic's cloud sends traffic to GitHub, it does so without holding any GitHub credentials. An Anthropic proxy sits on the path and adds them server-side, while the credentials themselves remain on Anthropic's servers in encrypted form. This is how credential handling works in Anthropic-hosted Claude Code cloud sessions.